To give Claude up-to-date Claude API reference material in an environment that supports Agent Skills, install the skill from Anthropic's open-source repository with one shell command:

```bash
npx skills add https://github.com/anthropics/skills --skill claude-api
```

The URL identifies the Anthropic skills repository, where the source can also be read. The value after `--skill` is the name of the skill being added, `claude-api`. Claude Code already bundles it, so this step isn't required there.